# Fixed team or spawned subagents: choosing an async pattern

Two ways of running several Claude agents at once appear in the Claude Cookbook's async multi-agent orchestration recipe of June 8, 2026. Both use the Anthropic Python SDK with `asyncio` and `claude-opus-4-8`. They also share a message `Hub` (an inbox and a status per agent), a tool-use loop named `run_agent`, and the custom tools `send_message` and `wait_for_message`. The difference lies in who decides the roster.

**Choose the fixed N-agent team when the roles are known in advance.** Your code lists them, as this three-agent dict does, and each entry goes to `run_agent` as `first_user_turn`:

```python
TASKS = {
    "lead": "You are the lead. Introduce yourself to the others. Once everyone has introduced "
    "themselves, finish with a one-sentence summary of the team.",
    "helper1": "You are a backend engineer named Ada. Introduce yourself to the others, then wait "
    "for their replies.",
    "helper2": "You are a designer named Bo. Introduce yourself to the others, then wait for their "
    "replies.",
}
```

A coordinating function, `run_team`, calls `hub.register(n)` for every name first and writes a system prompt for each agent that names it and its peers. It starts the helpers with `asyncio.create_task(run_agent(...))` and awaits the lead for the answer.

**Choose async subagents when the lead should create helpers during the run.** Here the lead starts alone and holds three more custom tools: `create_subagents`, `get_status` and `kill_subagents`. The spawn tool requires a `base_instruction` string and accepts an optional `per_subagent_instructions` array of at most 10 strings. It does not block: the call returns at once, and the helpers work in parallel with the lead.

The demo of this second pattern walks the whole path of spawn, status, collect and kill. Three helpers each sleep for some seconds, message "done" to the lead and wait for instructions. Meanwhile the lead checks their status, gathers the reports through `wait_for_message`, and then dismisses all three.